An electric utility drafts outage notices with Claude on Amazon Bedrock. Its existing setup calls the `InvokeModel` API, and a developer porting the job to Go copied a snippet built around `bedrock.NewMantleClient` before noticing that the names do not line up.

The snippet targets the wrong endpoint. In the Anthropic Go SDK, `bedrock.NewMantleClient` belongs to `bedrock-mantle`, while the `InvokeModel` API is on `bedrock-runtime`. The import stays the same:

```go
import "github.com/anthropics/anthropic-sdk-go/v2/bedrock"
```

For `bedrock-runtime`, the package provides two functions. `bedrock.WithLoadDefaultConfig(ctx)` takes just a context, and `bedrock.WithConfig(cfg)` takes a config value. Either one is meant for the `InvokeModel` API, so the developer drops the Mantle constructor and picks `bedrock.WithConfig(cfg)` if the job already has a config to pass in.